**Cross-organization replay (Claude API, preserved thinking)**

Cross-organization replay means resending a captured conversation with an API key from an organization other than the one that produced it. The Claude API still drops the capture's `thinking` blocks in this case, but it does not diagnose the drop. The result reveals nothing about whether the harness edits its history. For a useful preserved-thinking test, replay with a key that belongs to the organization the capture came from.